A developer with working Claude API code that needs better cache reuse starts by finding the code that assembles `system`, `tools` and `messages` and noting all of its inputs. Next, the inputs are sorted by how often they change. The third job is confirming that stable content is rendered before volatile content. Only then do `cache_control` breakpoints go in, at the boundaries between stability levels. An audit for silent invalidators, unnoticed changes that break the prefix, completes the five-step prompt caching workflow.